Anthropic's 2026 Agentic Coding Trends Report predicts that coding capabilities will democratize beyond engineering. It names non-technical teams in sales, marketing, legal and operations as gaining the ability to automate workflows and build tools. According to the report, they will do so with little or no engineering intervention or coding expertise. This is the first prediction listed under Trend 7.